**Avoiding a blocked EFS setup on Google Cloud**

To keep setup from stalling partway, a platform planning to offer Enterprise Frontier Safeguards (EFS), currently in beta, from a Google Cloud project should find out which restrictions it has in place. The first conversation is with the Anthropic account team, and the Google Cloud account team can also assist. That step applies when the platform uses VPC Service Controls, domain-restricted sharing, or both, since each is capable of blocking the setup.